`name` and `display_name` both label a custom Agent Skill on Claude Platform, under separate rules. `name` lives in the YAML frontmatter of the Skill's `SKILL.md` file. It is capped at 64 characters, allows only lowercase letters, numbers and hyphens, and may contain neither XML tags nor the reserved words `anthropic` and `claude`. `display_name` is optional, may run to 255 characters, and need not be unique within the workspace. Omitting `display_name` causes it to be derived from `name`.